**Enterprise defaults for Claude Dashboards, Motion, Docs, Slides, and Design**

Claude Dashboards and Claude Motion, Anthropic's beta features for live dashboards and animated explainers, are off by default for Enterprise organizations. Admins can turn them on in Organization settings > Artifacts. Claude Docs, Slides, and Design follow a different schedule: according to the October 8, 2026 announcement, they turn on by default on October 15, and admins had the option of turning them on from the day of the announcement.